Before launch, the founder of a houseplant-care app needs a budget for two abilities: checking a user's saved plant list through the app's own function, and looking up pest outbreaks on the internet.

On the Claude API, both are tool use, and the bill starts from tokens: all input tokens sent to the model, including those in the `tools` parameter, plus the output tokens generated. The plant-list function is a client-side tool, so it is priced like any other Claude API request, with no extra fee.

The internet lookup fits web search, a server-side tool. Server-side tools can add usage-based charges on top of tokens. Web search on the Claude API is charged per search performed, at $10 USD per 1,000 searches, plus standard token costs for search-generated content. The budget therefore needs a token line for both abilities and a per-search line for one.